`.ttl(...)` on `CacheControlEphemeral.builder()` chooses the lifetime, or time to live, of a prompt cache entry in the Claude Java SDK. Its argument is one of two constants: `CacheControlEphemeral.Ttl.TTL_1H` for one hour or `CacheControlEphemeral.Ttl.TTL_5M` for five minutes. Calling it is optional, and a `CacheControlEphemeral` can be built without it.

```java
import com.anthropic.models.messages.CacheControlEphemeral;

CacheControlEphemeral shortLived = CacheControlEphemeral.builder()
    .ttl(CacheControlEphemeral.Ttl.TTL_5M)
    .build();
```